A Python developer building a museum audio-guide scripting tool hashes a 20-character random string, prints it as hex, and calls that his challenge value for the approval request. Both the length and the encoding are wrong.

Claude Platform OAuth (beta; parameters can change) uses PKCE. The app creates a `code_verifier` of 43 to 128 characters and sends a derived `code_challenge` in the pushed authorization request (PAR). The formula is `BASE64URL(SHA256(code_verifier))` without padding, and `code_challenge_method` is `S256`.

```python
import base64, hashlib, secrets

code_verifier = secrets.token_urlsafe(48)  # 64 characters
digest = hashlib.sha256(code_verifier.encode()).digest()
code_challenge = base64.urlsafe_b64encode(digest).rstrip(b"=").decode()
```

The `rstrip` call removes the padding. He stores `code_verifier` on the server, because the later code exchange at `https://auth.claude.com/v1/oauth/token` requires it.